**Monday's refresh token stopped working right after the same user logged in with Claude again on Tuesday. Is that a bug?**

It's expected if Tuesday's sign-in included offline access, the approval that lets your app keep its access. A later sign-in with offline access ends the user's earlier tokens, and Monday's refresh token was one of them.

The sign-in connection itself, the lasting link between your app and the user's Claude account, survives. It keeps the same ID and takes on the scopes from the new sign-in. Overwrite the stored refresh token whenever you receive a new one, so that you hold only the user's newest. Signing in with Claude is a Beta Service, so its behavior can change during the beta.